**Q: I've been told that with Zoom WebSockets I'm the one who connects to Zoom, so there's no endpoint of mine sitting out in the open. Is that how it works?**

Yes, that matches how the WebSockets skill in the Zoom plugin for Claude (`setup-zoom-websockets`) describes it. The skill calls WebSockets a pull model, meaning you connect to Zoom. On security, it lists a direct connection with no exposed endpoint.

Webhooks run in the opposite direction. The skill calls them a push model, in which Zoom connects to you. For that approach, it says endpoint validation and IP whitelisting are required. The direction of the connection is therefore one of the main differences between the two ways of receiving Zoom events.